**What a Claude Code subagent's system prompt contains**

The Markdown body of a Claude Code subagent file, the text after the closing `---` of the frontmatter, is the subagent's system prompt. A subagent defined in such a file receives that prompt together with basic environment details, for example the working directory. It is not given the Claude Code system prompt, so the body you write is the system prompt that guides how the subagent behaves.